# `maxTurns`, `background` and `initialPrompt` (Python Agent SDK)

`maxTurns`, `background` and `initialPrompt` are optional fields of `AgentDefinition` in the Python Agent SDK. `maxTurns` is an integer giving the maximum number of agentic turns before the agent stops. `background` is a boolean that runs the agent as a non-blocking background task when invoked. `initialPrompt` is a string that is auto-submitted as the first user turn when the agent runs as the main thread agent.

```python
from claude_agent_sdk import AgentDefinition

agent = AgentDefinition(
    description="Reviews code changes",
    prompt="You are a code reviewer.",
    maxTurns=10,
    background=True,
)
```